# Admin runbook: disabling URL image and PDF sources in the Claude Console

This runbook is for an organization admin who plans to switch off **Allow images and PDFs by URL**. The setting governs the `url` source type, which an `image` content block can use in place of `base64` so that Claude reads an image hosted online.

## Before the change

1. Confirm the platform. The setting exists only for the Claude API, Claude Platform on AWS, and Claude Models on Google Cloud (Anthropic managed).
2. Assume that URL sources are currently allowed unless someone changed them, because the default is on.
3. Ask teams to move URL inputs to base64 data or to a `file_id` from the Files API. Both source types are unaffected.

## Making the change

Open the **Capabilities** page of the Claude Console and turn the setting off. Allow as much as an hour for it to take effect.

## What each surface does afterward

| Surface | Result for an image or PDF with a `url` source |
| --- | --- |
| Messages API request | Fails with error code `organization_media_urls_disabled` |
| Message batch | Each affected request returns an `errored` result |
| Claude Managed Agents session | The agent carries on without the file, even one sent before the change |

## What the switch does not cover

Web search, web fetch, and the MCP connector are each controlled by a setting of their own on the **Capabilities** page. An admin who wants to change those features changes them individually.

## Rolling back

Turning the setting on again is subject to the same delay of up to an hour. It does not restore files that a Managed Agents session dropped. Each of those has to be sent again in a new message.